A developer of a payroll calculator has written a loop that waits for Claude to propose code, runs it on a company server, and sends the output back. After switching to the code execution tool in the Claude API, that loop is unnecessary for these calls.

The code execution tool lets Claude run Bash commands and file operations in a sandboxed container. The API carries out each command server-side and hands the results to Claude inside the same request. The developer never runs the code and never sends `tool_result` blocks for code execution calls. One Messages API call can return the commands, their results, and Claude's written answer together.

One case differs in timing. If Claude calls one of the developer's own client tools alongside code execution, the execution result comes in a later response, once the `tool_result` blocks for the client tools have been sent.